One, three, six, or twelve months: those are the possible terms of an organization's reserved, prioritized capacity on the Claude API. The shortest runs for a single month and the longest for a full year. This length is the commitment duration of a Priority Tier commitment, which also fixes input tokens per minute, output tokens per minute, and a model version. Such commitments belong to the legacy service tiers feature and are closed to new purchases.